A screening scientist's pipetting robot logs which probe and pod it used and the names of the labware it moved liquid between. He searched the standard vocabulary and found no matching terms, so he needs somewhere to keep these details.

The field classification guide in the instrument-data-to-allotrope skill, part of the Bio-Research plugin in anthropics/knowledge-work-plugins, provides a place for them. Vendor-specific fields that don't map to standard Allotrope Simple Model (ASM) terms go in a `custom information document`. In the guide's liquid handler example, that block is nested inside an entry of the `device control document` array, next to `device type`:

```json
"device control document": [{
  "device type": "liquid handler",
  "custom information document": {
    "probe": "2",
    "pod": "Pod1",
    "source labware name": "Inducer",
    "destination labware name": "GRP1"
  }
}]
```

His probe, pod and labware names fit the same shape.